`betas` is the request field that turns on individual Claude API beta features in the Anthropic TypeScript SDK. It is an array, and each feature is enabled by adding that feature's beta header, a string identifier, when the message is created.

```typescript
const client = new Anthropic();
const response = await client.beta.messages.create({
  model: "claude-opus-5-6",
  max_tokens: 1024,
  messages: [{ role: "user", content: "Hello, Claude" }],
  betas: ["context-management-2025-06-27"]
});
```

The request above is sent to `claude-opus-5-6` and carries the header for context editing, which is in beta.